AI FYI is a program launched by the People team at Canto, a digital asset management company, during its rollout of Claude. As CEO Wain Kellum described it to Anthropic, the program pushed out weekly enablement, created space for live share-outs, and built a Slack community where team members share AI learnings, successes, and failures. Alongside it, Canto asked every manager to include a touchpoint on Claude in weekly 1:1s and integrated AI goal setting into its twice-yearly performance cycle.